**What's the one retention number for data the Claude API stores? I want to know when it gets deleted.**

A single figure won't describe it, because retention is documented feature by feature. Anthropic's commitment is to purge data retained by Claude API features on the shortest practical time to live (TTL), which is the period data is kept before removal. Anthropic also aims to give customers control over how long their data stays.

For specifics, open the documentation page of each feature you use. It states what is held and, where a specific TTL applies, the retention duration. If your application relies on several features that store data, check each of their pages.